**The incident brief template in Anthropic's legal plugin**

Anthropic's knowledge-work-plugins repository includes a legal plugin for in-house legal teams. Its `/brief` skill has an incident mode for developing situations such as data breaches, litigation threats, regulatory inquiries and IP disputes. The report from that mode opens with a fixed header:

```
## Incident Brief: [Topic]
**Prepared**: [timestamp]
**Classification**: [severity assessment if determinable]
```

The Classification line gives a severity assessment if one can be determined. Nine sections follow, in this order:

1. **Situation Summary** states what is known about the incident.
2. **Timeline** is a chronological summary of events, built from the available sources.
3. **Immediate Legal Considerations** covers regulatory notification requirements, preservation obligations and privilege concerns.
4. **Relevant Agreements** lists the contracts, insurance policies or other agreements that may be implicated.
5. **Internal Response** reports the response activity that has already occurred, based on email and chat.
6. **Key Contacts** names the relevant internal and external contacts identified from the sources.
7. **Recommended Immediate Actions** is a numbered list that starts with the most urgent action, followed by the second priority and so on.
8. **Information Gaps** records what is not yet known and needs to be determined.
9. **Sources Checked** says what was searched and what was not available.

The skill states that it assists with legal workflows but does not provide legal advice, and that qualified legal professionals should review a briefing before anyone relies on it.